# Decision guide: does your topic belong in the MCP Tool Annotations Interest Group?

Match your situation to a case below to see whether the Model Context Protocol (MCP) Tool Annotations Interest Group, under its charter of 2026-04-20, is the place for it. An SEP is a proposal in the process through which the MCP specification is changed.

**You wrote an SEP that adds or modifies a tool annotation.** In scope. The group reviews such proposals and gives feedback, with themes that include trust and sensitivity, agency, and model preferences.

**You have a real-world use case.** In scope. The group gathers use cases from server authors, client authors and host applications so that annotation decisions rest on practical needs. It also writes problem statements and recommendations on annotation design, coherence and prioritization, addressed to Working Groups or SEP authors.

**You need a binding change to the specification.** Out of scope. The group only recommends; the change itself goes through the SEP process.

**You want an SDK feature or a reference implementation built.** This is not the group's primary purpose. Implementation work may be explored in the experimental repository, `github.com/modelcontextprotocol/experimental-ext-tool-annotations`.

**You want to change how tools are discovered, invoked or managed over their lifecycle.** Out of scope when the change has no relation to annotations.

**Your idea concerns annotations on resources rather than tools.** Resource-level annotation work is related but tracked separately. The exception is work that directly intersects with tool annotation design.